**How legacy AGENTS.md settings are translated**

Older Claude Code settings with the values `claude`, `agents-fallback`, `both` or `none` still work for now, read respectively as `claude-md`, `claude-md-or-agents-md`, `claude-md-and-agents-md` and `managed-only`. An unrecognized value becomes `claude-md`, which adds nothing, and is never treated as the default that loads `AGENTS.md`. This lasts only while `instructionFiles` stays at its default; any other setting causes the legacy value to be ignored, with a transcript message asking for its removal. The legacy key is `projectInstructions`, the agents-md plugin's original option name.